A request that never sets effort runs at `medium` on Claude Sonnet 5.6, where its predecessor ran it at `high`. Effort is the Messages API setting (`output_config.effort`) that governs how much the model thinks. Two larger differences come with the lower default: the newer model offers no way to turn thinking off, and by default it answers edits to earlier turns with errors. Each token costs what it did before. These are the changes facing code that starts from Claude Sonnet 5.5, model ID `claude-sonnet-5-5`.